`go get github.com/anthropics/anthropic-sdk-go/v2` adds the Anthropic Go SDK to a Go module for use with the Claude API. The quickstart runs it right after `go mod init claude-quickstart`. The same path, `/v2` suffix included, appears in the import block of `main.go`, and `go run .` executes the program.

```bash
mkdir claude-quickstart && cd claude-quickstart
go mod init claude-quickstart
go get github.com/anthropics/anthropic-sdk-go/v2
```

```go
import "github.com/anthropics/anthropic-sdk-go/v2"
```